The Primary Owner of a Claude organization is the person who applies the HIPAA configuration when Claude Code is set up for a HIPAA-ready organization. Two other roles share the work. An IT or security administrator prepares developers' computers, and an Owner turns on cloud features such as Claude Code cloud sessions and Remote Control, which are available under the unified HIPAA configuration on Claude Enterprise plans and not under the earlier one.